Usage analytics is an admin feature on Claude business plans that Anthropic announced on August 20, 2025. It lets admins view analytics for Claude Code, Anthropic's coding agent, in Claude. The metrics include lines of code accepted, suggestion accept rate and usage patterns. Claude Code usage analytics comes with both the Team and Enterprise plans.